Code that waits for a `null` timestamp and then a filled one works for `user.message` in Claude Managed Agents, but it fails for events processed the moment they are received. Those come back with `processed_at` set on the very first sighting, so the awaited transition never happens and the item stays pending on screen. Acknowledge immediately whenever the first sighting has a populated `processed_at`. Three event types behave this way: `user.define_outcome`, `user.custom_tool_result` and `user.tool_result`.